A ticket lands on a front-end engineer's board at a training firm. It reads "prevent recording/screen capture", and it suggests closing the task by hiding some buttons in the Zoom meetings embedded in the company's site. He doubts that a toolbar change delivers what the ticket asks.

The Zoom plugin, a partner-built Claude plugin in anthropics/knowledge-work-plugins, addresses this case in its reference on Component View UI customization, Component View being the npm form of the Zoom Meeting SDK for Web. The reference says to ask which exact controls should be removed and whether the reason is UX or compliance. When it is a compliance or policy requirement, with "prevent recording/screen capture" as its example, the reference says to treat it as not solvable purely via the SDK UI.

The engineer can answer the ticket in those terms instead of marking it done after a toolbar edit.